An analyst named Kwame is sketching a market-research app with three needs. It has to find recent coverage of a company and show where each statement came from, read the whole text of an annual report page when a user pastes a link, and compute growth rates from a list of figures.

Claude Platform has a server tool, meaning a tool that Anthropic runs on its infrastructure, for each of these. Web search searches the internet and returns results with citations, which suits the first need. Web fetch retrieves the full content from URLs, which handles the pasted link. Code execution writes and runs Python in a sandbox, which covers the calculations. These three are the main server tools. Kwame declares the ones he wants in the `tools` array of his `messages.create` call.